The source ranking of the discover-brand skill in Tribe AI's Brand Voice plugin includes a rule for conflicts: when two brand sources disagree, the more recent one wins, unless the older one is explicitly marked as the "official" guide. Claude is also told to always prefer the most recent version of any document. In addition, any source older than 12 months that is not AUTHORITATIVE, the category for official and approved brand documentation, must be flagged in the discovery report.